**`retrieve`, `update` and `remove` on `client.organization.workspaces.serviceAccounts`**

In the Anthropic TypeScript SDK, these three methods act on one service account within a workspace. All of them target /v1/organizations/workspaces/{workspace_id}/service_accounts/{service_account_id}: `retrieve` uses GET, `update` uses POST and `remove` uses DELETE. Their first argument is the service account ID, not the workspace ID, and a parameters object follows it. `retrieve` and `update` return a `ServiceAccountWorkspaceMember`, while `remove` returns a `ServiceAccountRemoveResponse`.

```ts
client.organization.workspaces.serviceAccounts.retrieve(serviceAccountID, { ...params })
client.organization.workspaces.serviceAccounts.update(serviceAccountID, { ...params })
client.organization.workspaces.serviceAccounts.remove(serviceAccountID, { ...params })
```